An organization that wants its users to get wireframes, other designs or slide decks from Claude, and to change them by hand inside the artifact, turns on Design and Slides in Claude Desktop on third-party (3P). These features start out disabled, and devices need version 4.16336.0 or later. To have the output match company branding, the organization provides brand and style templates for Claude to follow, which are called design systems.